**Case-sensitive tool matching in `web_fetch` URL sources**

Upper and lower case letters count as different when tools are matched in the lists that include or exclude custom tools' results as sources of URLs for `web_fetch`, because the comparison is exact. In the `anthropic_beta_agents` data source of the Anthropic Terraform provider, those lists are `only.tools` and `except.tools` under `web_fetch.url_sources.client_tool_results`. Every entry identifies its tool with one read-only string attribute:

```
name
```